**Q: I keep rerunning our custom classifier in Claude Approvals and it returns the same answer. Is it stuck?**

You may have reached the point where it stops running fresh. Once a custom classifier has given three answers on the same diff, Claude Approvals normally repeats its last answer when you rerun it with a comment like `@claude approvals rerun repo/change_risk`.

The count is tied to the diff, so posting more rerun comments normally won't get a new result. Push a commit that changes the diff, and the classifier is able to run again. Remember that each run of a classifier is billed.